# Welcome note: your first hour with Claude Opus 5.6 on Amazon Bedrock

Our team reaches Claude through Amazon Bedrock's `bedrock-runtime` endpoint, and we test prompts with `ant`, Anthropic's command-line tool. These four steps get you to a first reply.

**Settle data retention before anything else.** Claude Opus 5.6 is a Covered Model, meaning it requires 30-day data retention unless the account qualifies for zero data retention. Confirm that the account meets this requirement before you send a request. When retention is turned off and the account isn't confirmed for zero data retention, Bedrock rejects calls to this model.

**See what your region offers.** A model is called by its inference profile ID, which is a routing prefix such as `global`, a period and the base model ID. Print the ones you can call, using your own region in place of `us-west-2`:

```bash
aws bedrock list-inference-profiles --region us-west-2
```

**Aim `ant` at Bedrock.** The latest version of `ant` goes to `bedrock-runtime` once `ANTHROPIC_BEDROCK_REGION` is set or `--bedrock-region` is passed. Several settings outrank the region and can redirect the call, so leave them unset: `ANTHROPIC_API_KEY`, `ANTHROPIC_AUTH_TOKEN`, an `ant` profile chosen with `--profile` or `ANTHROPIC_PROFILE`, Workload Identity Federation variables, and settings for other cloud platforms. Run `ant auth status` with the region setting you plan to use, and look for `(active)` on the `Bedrock` row.

**Say hello.**

```bash
ANTHROPIC_BEDROCK_REGION=us-west-2 ant messages create \
  --model global.anthropic.claude-opus-5-6 \
  --max-tokens 1024 \
  --message '{role: user, content: "Hello, world"}'
```

The signature comes from credentials in the default AWS credential chain. The one exception is a shell where `AWS_BEARER_TOKEN_BEDROCK` is set.